**Did managed settings or the GitHub connector get a proxy?**

An administrator of Claude Desktop on 3P (third-party inference) can answer two proxy questions from `main.log` in the app's logs directory. Whether Claude Code managed settings supplied proxy variables is visible in a line that states which variables were set or replaced, along with their settings file. Whether the built-in GitHub connector received a proxy is visible when `HTTPS_PROXY` appears under `envKeys` on the line reading `[github-mcp] bundled server connected`.